A platform administrator, Dmitri, is asked how the tools of a helper agent were set up in a session on Amazon Bedrock: were they switched on, and under what permission setting? He would like to read the answer from the session's threads without hunting down the person who configured it.

List Session Threads (`GET /anthropic/v1/sessions/{session_id}/threads`), in Claude's beta Managed Agents API on Amazon Bedrock, shows a `tools` array within a thread's `agent` object. The entry in the endpoint's example response is:

```json
{
  "configs": [],
  "default_config": {
    "enabled": true,
    "permission_policy": {
      "type": "always_ask"
    }
  },
  "type": "agent_toolset_20260401"
}
```

Its type is `agent_toolset_20260401`. The `configs` array is empty in this example, and `default_config` has `enabled` set to true with a `permission_policy` of type `always_ask`. Dmitri checks those same fields on the thread he was asked about.